Composition keywords in JSON Schema (`anyOf`, `oneOf`, `allOf`, `if`/`then`/`else`), together with `$defs`, make schemas expressive but can be expensive to validate. The Model Context Protocol (MCP) 2026-07-28 therefore says implementations SHOULD apply reasonable bounds to them. Examples of such bounds are a maximum schema depth, a cap on the total number of subschemas, or a time budget for each validation. The goal is to keep a malicious schema from acting as a Denial-of-Service vector against the validator.